A secondary school history teacher has been working through online lessons on using AI in her teaching. She wants to know whether the material simply stops after the last lesson or whether something at the end checks what she took in. The course she is taking, AI Fluency for educators, is offered by Claude Academy, and it closes with a final course quiz. That quiz is the last step of the course, so she should plan to sit it once the lessons are behind her. It has 6 questions that go back over the course's 4D Framework and its use in teaching, and passing it adds a completion badge to her account.